Unified Claude, the merging of Chat and Cowork into one Claude experience, is described by Anthropic as "one place for everything from asking a quick question to producing a deliverable with a full analysis." The description comes from Anthropic's on-demand webinar "Unified Claude: What it means for admins," and it covers both small requests and larger pieces of finished work.